A developer who wants Claude skills for DevExpress components in Blazor can find ten areas gathered in one marketplace plugin. Those areas are AI Chat, charts, gauges, Grid, Treelist, Pivot Table, Scheduler, Combo Box, Ribbon and Toolbar. The plugin that collects these skills appears in the Engineering and Code categories of the Claude marketplace, and its name is DevExpress Blazor Components.